If your build jobs and services can already obtain OpenID Connect (OIDC) tokens from Google Cloud, AWS IAM, or another standards-compliant issuer, those short-lived tokens can also get them into the Claude API. Nobody has to generate a permanent secret, place it in a CI system, rotate it later, or respond when it leaks, because no such secret exists. Anthropic calls this authentication option Workload Identity Federation, or WIF, and it relies on an identity provider that you run already.